A trivia-night app sizes its worker pool from the request cap saved on its workspace. The developer set that cap to 6,000 per minute, the call succeeded, and the pool was enlarged to match.

Success doesn't mean 6,000 is in force. The Set Workspace Rate Limits endpoint of Claude Platform's Rate Limits API stores an override even when it exceeds the organization's limit for the same limiter type. The API then enforces the lower of the two. The response shows both numbers:

```json
{
  "type": "requests_per_minute",
  "value": 6000,
  "org_limit": 4000,
  "source": { "type": "workspace" }
}
```

`value` is the stored override and `org_limit` is the organization's value, so this workspace is held to 4,000. The sizing code should use the smaller of the two fields. Going higher means requesting a higher organization limit. This endpoint is not available on Claude Platform on AWS.